**Getting copies of a Claude API Workspace's transcripts and cases**

By default, no copies are made of a Workspace's transcripts or of its cases (Anthropic's safety findings about the transcripts), because the default type `internal` involves no External Storage. An organization that wants the copies chooses `external` and supplies an `external_storage_id`; they go to that storage once the attach takes effect. The setting is `inference_data_privacy.transcripts_storage` in the beta Create Workspace request (`POST /v1/organizations/workspaces`), sent with the `efs-2026-10-01` beta header value.

```json
{
  "transcripts_storage": {"type": "internal"}
}
```